"Immediate Legal Considerations" and "Relevant Agreements" are two adjacent parts of the incident brief produced by the `/brief` skill in Anthropic's legal plugin. The first covers regulatory notification requirements, preservation obligations and privilege concerns. The second lists contracts, insurance policies or other agreements that may be implicated by the incident. The template shows them this way:

```
### Immediate Legal Considerations
[Regulatory notification requirements, preservation obligations, privilege concerns]

### Relevant Agreements
[Contracts, insurance policies, or other agreements that may be implicated]
```